**Catching wrong steps and private details before teammates receive a skill**

A skill built from a shared project could describe the team's process incorrectly, contain a password or private detail, or hold material the agency does not permit sharing. The creator looks for each of those problems before sending it to anyone, by reading the description and every instruction. In Claude Desktop for Claude for Government, the skill is available for that read under Plugins, then Skills.